PURSUE and INVESTIGATE are two of the three bottom-line verdicts in the `/ip-legal:invention-intake` skill, part of the ip-legal plugin in Anthropic's claude-for-legal repository. PURSUE means enough screens are clear, or clearly fixable, to warrant a prior-art search and attorney review. It stands for "passes the initial screen, investigation warranted" and does not mean "patentable." INVESTIGATE means one or more screens flagged something needing more information, specialist review or a clarifying question to the inventor, and the specific open item must be named.